**Why personalized details can stop cache reads**

A support app adds each customer's name and recent orders to the top of its system prompt so Claude can personalize answers. The cached returns policy is then never reused from one customer to the next, because every customer's requests open differently. Moving the name and orders past the `cache_control` marker, beside the customer's question, fixes this. The rule behind it comes from Claude API prompt caching: the prefix (everything up to and including the marked block) must be identical to be read, and any altered text triggers a new write.